Jonah, a student working on an immigration case, finished a draft declaration and a page of analysis on the claim's weak points. His supervising attorney also passed along a privileged note. He considers filing everything alongside the record of client calls.

In the Claude for Law School Clinics plugin (legal-clinic), none of those belong in the `client-comms/` folder, which holds per-case logs of client contact. Substantive case analysis goes in the intake, memo and status files. Drafts of documents are kept in separate case folders. Privileged attorney-only notes stay in whatever the clinic uses for internal case notes. So Jonah puts his analysis in the memo or status file, saves the declaration draft in the case folder, and leaves the attorney's note in the clinic's internal case notes.